Reviewing pull requests is the job of a small bot that a team wrote with the Claude C# SDK. The developer wants Claude to work harder on each review, so she types `Effort =` directly into the `MessageCreateParams` initializer next to `Model` and `MaxTokens`, and finds no such property there.

The setting she wants is the effort parameter of the Claude API. In the C# SDK it is not a top-level property of the request. It sits one level down, inside `OutputConfig`:

```csharp
OutputConfig = new OutputConfig { Effort = Effort.High },
```

That line goes inside the request initializer. No wrapper object or cast is needed around `Effort.High`. The property's type is `ApiEnum<string, Effort>`, which has an implicit conversion from the `Effort` enum, so the enum value is assigned as it is.